Before a trial opens, a biostatistician wants to be sure his analysis plan has a place for everything, including a look at the data partway through and results for particular groups of patients. The NIH/FDA clinical trial protocol template, bundled with the clinical-trial-protocol skill in Anthropic's anthropics/healthcare repository, gives him a checklist in Section 9.4, Statistical Analyses.

It begins with 9.4.1 General Approach and 9.4.2 Analysis of the Primary Efficacy Endpoint(s). Seven more subsections follow: 9.4.3 Analysis of the Secondary Endpoint(s), 9.4.4 Safety Analyses, 9.4.5 Baseline Descriptive Statistics, 9.4.6 Planned Interim Analyses, 9.4.7 Sub-Group Analyses, 9.4.8 Tabulation of Individual participant Data and 9.4.9 Exploratory Analyses.

His mid-trial look goes under 9.4.6 and his group results under 9.4.7. If a subsection does not apply to his trial, the template asks him to keep it and mark it not applicable.